A QA engineer is told that every agent in a multi-agent pipeline now sees the elapsed time. She doesn't want to take that on trust or ask a model what it saw; she wants evidence from the run itself.

The Claude Cookbook notebook "Multi-agent teams under latency pressure and budgets" (Python, Messages API, September 18, 2026) provides deterministic readers that print what the run's own log recorded:

```python
result = await run_team(QUESTION, latency_pressure=True)
show_first_prompts(result)
show_clock_lines(result)
```

`show_first_prompts` prints the first message the lead and the first helper received, each with the clock line that followed it. Under latency pressure, the time-matters sentence ends both messages. `show_clock_lines` prints each agent's clock lines in order, such as `[elapsed 0s] -> [elapsed 4s]`. A helper's first line should show team time rather than 0s. If no clock lines were logged, it prints "No agent was shown a clock in this run."